Every answer about an investigation log is supposed to carry the IDs of log entries, whether the attorney asked what a witness said, where accounts conflict, or what the strongest evidence is. The requirement is stated with the word "always". It is one of three instructions given to Claude by `investigation-query`, a skill in the Employment Counsel Plugin (`employment-legal`) of Anthropic's claude-for-legal GitHub repository.